**Q: Sometimes a teammate fills in an MCP server's form in Claude Code with a project key we retired. How can a hook stop that answer from reaching the server?**

Use an `ElicitationResult` hook, the event that fires after a user responds to an MCP elicitation (a server's request for input) and before the response is sent. When your script spots the retired key in the input's `content`, have it exit with code 0 and print this:

```json
{
  "hookSpecificOutput": {
    "hookEventName": "ElicitationResult",
    "action": "decline"
  }
}
```

The MCP server then receives `decline`, without the values the user entered. For answers that are fine, exit 0 with no output and the response passes through unchanged.